**Gamma: A Visual Communication Platform Powered by Claude**

Gamma appears on the Claude Marketplace as a visual communication platform powered by Claude. According to its listing, the product takes either an idea or content that already exists and turns it into polished presentations, documents, websites and more in minutes.

The listing's fuller description calls Gamma an AI content creation platform for visual communication at scale. Work begins with a description: the user says what they want to communicate. Gamma's proprietary AI storytelling engine then creates the content. In the listing's account, the result looks professionally designed, is on brand and is ready to share.

Presentations show the division of labor most clearly. The person making a deck has two ways to supply the input. One is to describe the topic, and the other is to connect source material. Gamma handles four things from there:

1. Structure
2. Layout
3. Imagery
4. Copy

This is the basis for the listing's claim that Gamma can dramatically reduce presentation prep. The user contributes the subject or the material behind it, while the platform takes on the organizing, the visual arrangement, the pictures and the wording. The statements about speed and design quality are the listing's own description of the product.